A game studio uses Claude to drive a character that calls tools such as an inventory lookup. Between Claude's turns, the server has to do unrelated simulation work, and requests must travel through the studio's own network layer. Fitting this into the SDK's automatic loop keeps getting awkward.

The tool runner in the Claude API SDKs is a beta helper that runs the tool loop and offers per-turn hooks. It is the default for custom-tool agents, but a manual agentic loop fits when you want to own the entire loop. That includes control the runner doesn't expose: a custom transport, request shapes the SDK cannot build, or per-token streaming on SDKs whose runner lacks it. It also includes preferring not to take the beta dependency, and control flow that doesn't match the hooks, such as interleaving unrelated work mid-loop. The studio meets two of these conditions and should write the loop itself.